A freelance developer named Ibrahim delivered a document chatbot with two buttons, "overview" and "find detail", and his client's staff keep pressing the wrong one. He wants a single question box that decides for them.

LlamaIndex's `RouterQueryEngine` routes each query to one of a list of query engine tools, and a selector makes the choice. The Claude Cookbook notebook "RouterQuery engine" (March 1, 2024) assembles it in Python with `LLMSingleSelector`, with Claude Opus 5.5 set as `Settings.llm`:

```python
from llama_index.core.query_engine.router_query_engine import RouterQueryEngine
from llama_index.core.selectors.llm_selectors import LLMSingleSelector

query_engine = RouterQueryEngine(
    selector=LLMSingleSelector.from_defaults(),
    query_engine_tools=[
        summary_tool,
        vector_tool,
    ],
)
```

`summary_tool` and `vector_tool` are `QueryEngineTool` objects that wrap a summary query engine and a vector query engine. Ibrahim connects his one box to `query_engine.query(...)` and removes the buttons.